To save time, a public library consortium's developer proposes a fast lane: once the instruction package behind Claude's reading recommendations has been vetted, later edits need only a glance at the changed lines.

Enterprise practice for Agent Skills, which are directories holding `SKILL.md` and any bundled files, has no such fast lane. Each update to an approved Skill is handled as a new deployment and goes through a full security review. That review includes reading all content in the directory, running scripts in a sandboxed environment, and checking for adversarial instructions, network calls and hardcoded credentials.

The second gate is evaluation. The complete evaluation suite runs before the new version is promoted, covering the Skill alone and alongside existing Skills. The Skill's author should not be the reviewer. Until both gates are cleared, production requests stay pinned to the version approved earlier.